While tidying a budgeting widget's HTML, Oskar deleted a line in the head that seemed redundant, since his script already sets the light or dark mode. A tester then reported a brief solid flash each time the widget loaded in Claude.

The deleted line belongs in every themed MCP App:

```html
<meta name="color-scheme" content="light dark" />
```

It is true that `applyDocumentTheme`, a helper from `@modelcontextprotocol/ext-apps`, sets the root `color-scheme` at runtime. That happens only after the script runs, though. Before then, the browser can give the iframe document an opaque backdrop if its `color-scheme` differs from the embedding page. The meta tag covers that first paint and prevents the opaque-backdrop flash. Oskar restores the tag and keeps the `applyDocumentTheme` call too, because the call also sets `<html data-theme>` from the host's theme.